**Q: I came across something called Duvo while browsing Claude plugins. What is it for?**

Duvo is a plugin in the Claude marketplace, listed at claude.com/marketplace/plugins/duvo-mcp. Its one-line description reads "Create, monitor, and manage your Duvo automations," and it lets you do that work from Claude. The listing has an "Add to Claude" link, and the plugin connects to your Duvo workspace. It supplies a set of named tools, among them `createAgent`, `createCases`, `createClarityProcess` and `answerPulseDashboardQuestion`. Those tools cover agents, cases, Clarity processes, Pulse dashboards, and connections and credentials.